**Starting a first Claude Code cloud session with no environment**

Someone who has never set up an environment can usually still launch a Claude Code cloud session, which is Claude Code running on cloud infrastructure rather than on their own machine. The missing piece is supplied for them: cloud session features automatically create a default cloud environment. That doesn't apply inside an organization that has turned off personal environments. A member of such an organization picks one of two other kinds, either an organization-shared environment or a self-hosted environment, in which the work runs on the organization's own runners.